`.opus5` is a `ClaudeModel` constant in Claude for Foundation Models, Anthropic's beta Swift package for Apple's Foundation Models framework, and it stands for the API model ID `claude-opus-5`. The other constants mirror their API IDs in the same manner, and each one carries its model's capabilities. Constants for new models arrive in package releases. Look at `ClaudeModel` in Xcode to see which ones currently exist.